Showing or hiding one piece of the Zoom Video SDK UI Toolkit's interface means passing a container to a matching method. Chat uses `showChatComponent` and `hideChatComponent`, users has `showUsersComponent` and `hideUsersComponent`, controls has `showControlsComponent` and `hideControlsComponent`, and settings uses `showSettingsComponent` and `hideSettingsComponent`. For hiding all the components, no container is passed: the call is `hideAllComponents()`. This set is documented in the Zoom plugin's `ui-toolkit/web` skill.

```javascript
uitoolkit.showChatComponent(container);
uitoolkit.hideChatComponent(container);
uitoolkit.hideAllComponents();
```